**Facebook Posts Skills - Automations.app: From Goal to Handoff**

Facebook Posts Skills - Automations.app is a plugin listed in the Claude marketplace. It bundles 12 Agent Skills devoted to organic Facebook Page posts, a category that its listing keeps separate from Ads and Reels. According to the listing, the 12 skills cover editorial briefs, captions, calendars, link previews, accessible visuals, approval packets, post inventory, insights, format reviews, comment drafts, experiments and weekly reports.

Three of the skills deal with making a single post. The first, `facebook-post-editorial-brief`, starts from a business goal and turns it into a focused brief for an organic Page post. That brief has one reader outcome and measurable evidence.

Caption writing belongs to `facebook-post-copy-variants`. The listing describes its output as native organic Facebook Page post captions and names three qualities for them: clear hooks, specific proof and a truthful call to action.

The third skill, `facebook-post-approval-packet`, prepares a handoff. Its product is an exact version of the organic Page post that a human can review and then publish in their authorized composer. The person, not the skill, carries out the publishing step.

All three skills carry the same scope statement in the listing: "For organic Page posts only; not Ads, Reels or publishing." A brief, a caption and an approval packet from this plugin are therefore all materials for an organic Page post, and none of the three skills is meant for paid Ads, for Reels or for putting content live.